**A developer says Claude Code asked them to approve `CLAUDE_CODE_GATEWAY_HINT_HEADERS`, they said no, and it quit. Bug?**

That's expected behavior on older versions. When a Claude apps gateway policy adds `CLAUDE_CODE_GATEWAY_HINT_HEADERS: "1"` to its `env` block, anyone running Claude Code before v2.1.340 gets an approval prompt for the variable. Declining that prompt makes Claude Code exit.

Administrators add the variable while preparing to turn on `require_loaded_settings`, the gateway option that rejects most programs other than Claude Code. The recommended preparation has developers update Claude Code to v2.1.340 or later first, ahead of adding the variable, so have this developer update.